**Showing charts, forms or video players from an MCP server**

A Model Context Protocol (MCP) server that needs to put a chart, a form or a video player directly into a conversation can do so through an optional extension for interactive UI elements. The elements appear inline in conversational MCP clients. The extension has reached the Stable stage and is found in the GitHub repository `modelcontextprotocol/ext-apps`. Its name is MCP Apps.